# Code review: a Python client for List Plugin Marketplaces

The submitted script calls the Claude API's Plugins API, available to Claude Enterprise organizations without HIPAA readiness enabled, over plain HTTP with the Python `requests` library.

```python
URL = "https://api.anthropic.com/v1/organizations/plugin_marketplaces"
body = requests.get(URL, headers={"Authorization": f"Bearer {key}"}).json()
for m in body["data"]:
    print(m["name"], LABELS[m["source"]])
```

**Missing version header.** The `anthropic-beta: ce-plugins-2026-09-01` header can be skipped, but a request that skips it has to carry `anthropic-version`. This one sends neither.

**Only the first page is read.** With no `limit`, a page holds 20 marketplaces. The response's `next_page` token, a string or null, must be returned as the `page` parameter (up to 2048 characters) to get the rest.

**Small pages spend a shared allowance.** The rate limit is 300 requests per minute for the organization the key was created in, or for the parent organization when the key has no organization of its own. All Plugins API `GET` and validation requests draw on the same 300. Raising `limit`, which ranges from 1 to 1000, cuts the number of calls.

**The label lookup can crash.** When `source`, `sync_status` or `default_installation_preference` holds a value that the API does not yet name, the value comes back as stored. `LABELS[...]` then raises `KeyError`, so the lookup needs a fallback.

```python
headers = {"Authorization": f"Bearer {key}", "anthropic-version": "2026-10-21"}
params = {"limit": 1000}
while True:
    body = requests.get(URL, headers=headers, params=params).json()
    for m in body["data"]:
        print(m["name"], LABELS.get(m["source"], m["source"]))
    if body["next_page"] is None:
        break
    params["page"] = body["next_page"]
```